Dana runs a small landscaping company and has noticed that she learns about almost everything from email first: a supplier's bill, a homeowner asking for a quote, a request to move a site visit, an unhappy customer. She wonders why a tool that sorts mail would matter to the rest of her business.

Anthropic's Small Business plugin, in the GitHub repository anthropics/knowledge-work-plugins, is built around that observation. The handoffs reference for its inbox-manager skill explains that bills, new leads, scheduling requests and customer complaints all arrive as email before they exist anywhere else. That makes inbox-manager the trigger surface for the rest of the plugin, meaning the place where work for other skills begins. A vendor bill, for example, is passed to `ap-processor`, and an inquiry from a stranger is passed to `speed-to-lead`.